`compartment_id`, the identifier of a Workspace's encryption compartment in the Claude API's beta `BetaWorkspace` object, does not need to be referenced in a key configuration on GCP or Azure. On those two clouds, Anthropic automatically enforces the binding between a customer-managed encryption key (CMEK) and the compartment. AWS KMS differs: for a CMEK there that isn't bound to a user profile, the key-policy condition should reference the `compartment_id` value.